**Should I increment `Version` myself, and where does the ID go?**

*Updating a Claude Managed Agents agent in Go. I put `agent.Version + 1` in the params because I'm making the next version, and I can't figure out which struct field takes the ID.*

Two corrections. The agent ID is a positional argument to `client.Beta.Agents.Update`, placed right after `ctx`. And `Version` in `anthropic.BetaAgentUpdateParams` is set to the existing `agent.Version`, with no arithmetic, wrapped in `anthropic.Int`. The fields you are changing sit beside it, and `System` is wrapped in `anthropic.String`:

```go
updatedAgent, err := client.Beta.Agents.Update(ctx, agent.ID, anthropic.BetaAgentUpdateParams{
    Version: anthropic.Int(agent.Version),
    System:  anthropic.String("You are a careful reviewer of Go code."),
})
if err != nil {
    panic(err)
}
```

An update that changes the agent creates the new version, and the Anthropic Go SDK hands its number back in `updatedAgent.Version`.